**Key takeaway of "Break a workflow down into steps"**

The lesson "Break a workflow down into steps," from the Claude Academy course AI Fluency for Scientists (beta), ends with a troubleshooting method. When you ask an AI for help with something and it fails, break the job down into steps to find where something went wrong. Name the inputs, the process, the outputs and a way of checking for each step. Then work on one step at a time.